**Dictating a prompt with the Space key**

With voice dictation enabled in Claude Code, you can speak a prompt rather than type it. The default trigger is Space in the main chat input, and the `/voice` mode decides whether it is held down or tapped. In the keybindings file, which `/keybindings` creates or opens, the input area is the `Chat` context and the dictation action is named `voice:pushToTalk`.